A mathematics lecturer, Dr. Haddad, notices that Maxima code no longer appears in color in his terminal coding tool. A teaching assistant remarks that the installed program also seems smaller, and they wonder whether the two are connected.

Claude Code 2.1.251 lists two relevant entries. One is an install size improvement: the native binary is about 5 MB smaller. The other is the removal of syntax highlighting for six rarely used languages, which made the binary 2.5 MB smaller. The six are 1c, gml, isbl, mathematica, maxima, and sqf.

Maxima is on that list, so the missing highlighting is intended and is tied to the 2.5 MB saving. If Dr. Haddad also works with Mathematica code, its highlighting was removed in the same version.